**How to Scaffold a Small Claude Code Plugin with One Slash Command**

These steps follow the plugin-structure skill from Anthropic's plugin-dev plugin. The result is a plugin that offers a `/review` command.

**Step 1: Pick a name.** A plugin's name must use kebab-case, which means lowercase words joined by hyphens. It must be unique across installed plugins and contain no spaces or special characters. The skill's example names are `code-review-assistant`, `test-runner` and `api-docs`; this guide uses the first.

**Step 2: Write the manifest.** The manifest, `plugin.json`, holds the plugin's metadata and configuration, and it has to live in the `.claude-plugin/` directory. Only `name` is required:

```json
{
  "name": "code-review-assistant"
}
```

**Step 3: Create the one component directory you need.** The skill says to make directories only for components that the plugin actually uses, so this plugin needs `commands/` and can skip `agents/`, `skills/` and `hooks/`. Put `commands/` at the plugin root, not inside `.claude-plugin/`, and keep every directory and file name in kebab-case.

```
code-review-assistant/
├── .claude-plugin/
│   └── plugin.json
└── commands/
    └── review.md        # /review command
```

**Step 4: Write the command file.** A command is a Markdown file with YAML frontmatter, followed by its implementation instructions. Fill in this template for `review.md`:

```markdown
---
name: command-name
description: Command description
---

Command implementation instructions...
```

Every `.md` file in `commands/` loads automatically and integrates as a native slash command in Claude Code, so the manifest does not need an entry for `review.md`.